Prompt caching reads have a standard price of 10% of a model's base input price, with two groups of exceptions. Claude Opus 5.6, Claude Opus 5.5, Claude Sonnet 5.6 and Claude Sonnet 5.5 are billed at 5%. Claude Fable 5.2, Claude Mythos 5.2, Claude Fable 5.1 and Claude Mythos 5.1 are billed at 2.5%. Because of these exceptions, one percentage cannot describe cache reads across all Claude models.